An organization adds an OpenTelemetry destination through the Claude API with `POST /v1/organizations/telemetry_destinations`, the beta endpoint named Create a Telemetry Destination. To see the destinations that exist, or only the ones covering particular workspaces, it sends `GET` to the same path. That second call, List Telemetry Destinations, puts the newest destination at the start of the results.